**I asked Claude for a deck and got something that opened inside the chat instead of a PowerPoint file. What went wrong?**

Nothing broke. When you ask Claude for a deck or a document without naming a file format, Claude may make it as an artifact instead of a file. An artifact is content that you edit in Claude and export when you're done, so your work isn't stuck: keep refining it there and export it at the end.

If you want a file from the start, name the format in your request. "Turn these notes into a PowerPoint" says which format you want, while "turn these notes into a deck" leaves that choice open. The same applies to documents.